Concurrent-request timing in Claude prompt caching determines when a newly written cache entry can be used. An entry becomes readable only after the response to the request that writes it begins streaming. If N requests with identical prefixes are sent to the Claude API in parallel, every one of them pays full price, because none is able to read an entry that the others are still in the middle of writing.